**Finding, checking and starting settings for Claude Managed Agents sandboxes on Kubernetes**

An operator writing a settings file for the `cma-sandboxes` Helm chart, used to self-host Claude Managed Agents sandboxes, has a place to look for each need. For a full settings file that matches a given kind of cluster, open `examples/`. To learn what any setting means, read `values.yaml`, where all of them are documented. A typo in a setting's name gets rejected, and the file responsible for that check is `values.schema.json`.